**How do I put a button and some text side by side in a Claude Code mod's pane?**

Wrap them in `Box`, the flex container that works everywhere and lays out its children in a row or a column:

```javascript
Box({
  flexDirection: 'row',
  columnGap: 2,
  children: [
    Button({ key: 'more', label: 'Add one', onPress: addOne }),
    Text({ children: ['Count: 0'] }),
  ],
})
```

The terminal draws `[ Add one ]  Count: 0`. `Box` also takes layout props such as `borderStyle`, `width`, and `overflowX`, the last of which needs Claude Code v2.1.326 or later. Spacing props like `columnGap` and `padding` accept a number or a step name from `'xs'` to `'xl'`. Step names need v2.1.299 or later; on an earlier release, a tree that uses one doesn't draw.